An orchestra's lone IT developer is listing which login addresses Claude must reach before members can sign in to a sheet-music library, an MCP server behind an MCP tunnel in Claude Enterprise. His list has only the sign-in page on it.

That page, the authorization endpoint, is the browser's job. Claude makes three other kinds of call during OAuth sign-in: to the metadata, to the token endpoint, and to the dynamic client registration endpoint if there is one. Every one of these must be public or on a tunnel hostname.

He can learn which URLs Claude will try by opening the two documents it reads by default. The first is the authorization server's metadata, usually at `/.well-known/oauth-authorization-server` or `/.well-known/openid-configuration`. The second is the MCP server's `/.well-known/oauth-protected-resource`. He then checks each URL that Claude calls against that public-or-tunnel rule.